Travelers standing at a ferry terminal ask the operator's chat assistant whether the next sailing has room for a car. The assistant runs on Claude Opus 5.6 through the Claude API. It pulls passages from a fares knowledge base, calls a tool for availability and carries a long prompt. The developer has already lowered the effort level, yet answers still arrive too late to help.

This is the point at which to try Claude Haiku 5.5. It is the suggested model for a support chatbot when retrieval-augmented generation (RAG, fetching reference text into the prompt), tool use or long prompts keep replies too slow after effort has been reduced.

Claude Haiku 5.5 is fastest at `low` effort, a level that suits chat and short tool tasks. An availability check is a short tool task, so the developer switches the model and sets effort to `low`.